**Q: My tracing backend shows a service called `claude-platform` that I never created. Where does it come from, and how do I tell its spans apart from the SDK's?**

Those OpenTelemetry spans come from the Claude API. API spans have `service.name` set to `claude-platform`, and their instrumentation scope is `com.anthropic.claude-platform`.

Spans from the Anthropic SDK appear under your application's own `service.name`. Their instrumentation scope is `com.anthropic.sdk.<language>` or `com.anthropic.sdk.cli`, and it comes with the package's version. On a cloud platform's client, the SDK's scope also ends with `.<platform>`.

To separate the two emitters in a query, filter on the scope: `com.anthropic.claude-platform` selects Claude API spans, and scopes that start with `com.anthropic.sdk.` select Anthropic SDK spans.